**The `tool_choice` parameter (Claude API, count_tokens)**

`tool_choice` states how the model should use the tools provided in a request. It is an optional body parameter, of type ToolChoice, on the Claude API's token-counting endpoint `POST /v1/messages/count_tokens`. Four behaviors can be expressed: the model can use a specific tool, use any available tool, decide by itself, or not use tools at all.